**An underscore in the version field**

A request body containing `anthropic_version`, spelled with an underscore, together with a URL that carries the model, is formatted for Agent Platform prediction endpoints. Those endpoints are the API surface of Claude Models on Google Cloud (Google managed). The Claude API arranges things the other way around: there the model travels in the body and the version in a header named `anthropic-version`.